**`--format`: accepted values and which ones are indented JSON**

`--format` is the `ant` CLI's global flag for the shape of Claude API output. It accepts `auto`, `json`, `jsonl`, `yaml`, `pretty`, `raw` and `explore`. Both `auto` and `json` produce indented JSON. `pretty` is for people: it draws a box around the response, and the result is not JSON, so it should not be sent to a JSON parser.

```bash
ant models retrieve --model-id claude-opus-5-6 --format pretty
```